A comment box in Claude Docs responds to these keys:

- Return or Cmd+Return (Enter or Ctrl+Enter on Windows) posts the comment.
- Shift+Return (Shift+Enter on Windows) adds a new line.
- @ mentions someone.
- Escape discards the draft or leaves the box.

Because Return alone posts the comment, a line break inside the box needs the Shift key.